**The last steps of a Kubernetes proxy setup**

Pointing runners at the proxy finishes the setup, but verification comes before it. With the key Secret created, open the log from the first time the pod started and read the license notice and beta notice there. Then confirm the proxy's state by running both the health checks and the listener checks. This is the closing sequence for a self-hosted Agent Proxy deployed in a Kubernetes pod for Claude Code runners.